**An empty `allowed_hosts` list and its effect on `web_search` and `web_fetch`**

`allowed_hosts` controls which sites the web tools can reach in a Claude Managed Agents environment with `limited` networking. If it lists no hosts, `web_search` yields no search results and `web_fetch` yields no page, even though the tools are enabled in the agent config. Whenever either tool is turned on under `limited`, add every site that the job has to reach to `allowed_hosts`.